A dedicated `edit` tool in an agent built on the Claude API can perform a staleness check before it writes. The check asks whether the file has changed since Claude last read it, and if so, the tool can reject the write. A bash tool, which passes along only an opaque command string, cannot enforce that invariant.